Developers lose engineering time when a security scanner raises false positives, meaning alerts about issues that are not real. Cutting that waste while helping developers detect, filter and fix code vulnerabilities is the job of many AI-assisted features that run on Claude accessed through Amazon Bedrock. The company behind them is Semgrep, which Anthropic's customer case study describes as a small North American firm in the cybersecurity industry.